A regional sales director wants to glance at one table and see which marketing numbers are hitting their goals and which are slipping.

The Key Metrics Dashboard in the `performance-report` skill of Anthropic's Marketing plugin (knowledge-work-plugins repository) presents core metrics in a summary table with six columns:

| Metric | This Period | Prior Period | Change | Target | Status |
|---|---|---|---|---|---|

The Status column uses three indicators. "On track" means the metric is meeting or exceeding its target. "At risk" means it is below target but within an acceptable range. "Off track" means it is significantly below target. The director can read down the Status column first, then look across at Change and Target for any row marked at risk or off track.